`anthropic._types.AsyncTransport` is one of four transport and proxy names missing from the `anthropic` Python SDK 1.x, whose HTTP layer is `httpx2`. Each has a replacement in that library.

| Removed | Use instead |
|---|---|
| `anthropic._types.AsyncTransport` | `httpx2.AsyncBaseTransport` |
| `anthropic.Transport` | `httpx2.BaseTransport` |
| `anthropic.ProxiesTypes` | `httpx2.Proxy` |
| `anthropic._types.ProxiesDict` | `httpx2.Proxy` |

The constants `anthropic.HUMAN_PROMPT` and `anthropic.AI_PROMPT` were also removed in 1.x, but nothing replaces them.